**Where handshake data went in stateless MCP**

The protocol version, the client's identity and the client's capabilities were once exchanged at Model Context Protocol (MCP) initialization. SEP-2575, created 2025-06-18 and since preserved as a Final historical record rather than the authoritative specification, moves them into each request as three mandatory `_meta` keys. A fourth key, for the desired log level, may be left out.

```ts
"io.modelcontextprotocol/protocolVersion": string;
"io.modelcontextprotocol/clientInfo": Implementation;
"io.modelcontextprotocol/clientCapabilities": ClientCapabilities;
"io.modelcontextprotocol/logLevel"?: LoggingLevel;
```

Together with the still-optional `progressToken`, these keys make up the TypeScript interface `RequestMetaObject`.